**What makes a Plugin identifier valid**

An identifier such as `review-pr` passes when a Plugin is uploaded to a Claude Enterprise organization, while `Review_PR` fails because it has uppercase letters and an underscore. Spaces and other punctuation are refused as well. The allowed characters are digits, hyphens, and lowercase letters of any alphabet, to a maximum of 64. The value is written in the manifest, `.claude-plugin/plugin.json`, which also supplies `display_name`, `description` and `manifest_version`. The Plugins API's Create Plugin endpoint, `POST /v1/organizations/plugins`, uses it as the Plugin's `name`.